The summary of a warehouse shift-handover plugin ends in the middle of a sentence after upload. Its author wrote about 700 characters of description in the top-level `SKILL.md`, whose frontmatter also declares `commands`, and left `plugin.json` nearly empty.

This is how the Plugins API for Claude Enterprise organizations builds the manifest. If a top-level `SKILL.md` declares plugin components under a manifest key, the server merges it in. A `description` taken from that file is cut to its first 500 characters. The frontmatter's `name` becomes the manifest's `displayName`, cut to its first 64 characters.

A value that `plugin.json` already sets takes precedence, so the author can write both fields in `.claude-plugin/plugin.json`, keeping `displayName` within 64 characters and `description` within 500:

```json
{
  "name": "shift-handover",
  "displayName": "Shift Handover",
  "description": "Drafts handover notes for warehouse shift leads."
}
```